**I assumed the authorize and token URLs for signing in with Claude live on identity.anthropic.com, since discovery does. Wrong?**

Wrong host. The discovery document for signing in with Claude (a beta feature) is served from `identity.anthropic.com`, but the three endpoints it lists are all on `auth.claude.com`:

```
authorization_endpoint                 https://auth.claude.com/oauth/authorize
pushed_authorization_request_endpoint  https://auth.claude.com/v1/oauth/par
token_endpoint                         https://auth.claude.com/v1/oauth/token
```

Watch the paths as well. The token endpoint and the pushed authorization request (PAR) endpoint both begin with `/v1/oauth/`, while the authorization endpoint is `/oauth/authorize` with no `/v1` prefix. Endpoints can change during the beta, and the discovery document at `https://identity.anthropic.com/users/.well-known/openid-configuration` is where these fields are published.